To revisit whether the Claude Duet desktop app may use a Mac's camera, microphone, location, photos, reminders, or calendars, or whether it may send notifications, open System Settings and look under Privacy & Security and under Notifications. macOS puts the question to the user before Claude Duet for Mac does any of these things, and those two panels are where the answers are changed.